# Code Review: Building a Browser `tool_result` in Python

This Python function builds a `tool_result` dictionary for the Claude Messages API after a successful browser toolset call. It includes a `browser_state` block, which describes the open tabs and the side effects of the call.

```python
def build_result(tool_use, tabs, opened):
    changes = [
        {"type": "tab_opened", "tab_id": t["tab_id"], "url": t["url"]}
        for t in opened
    ]
    return {
        "type": "tool_result",
        "tool_use_id": tool_use["id"],
        "content": [{"type": "browser_state", "tabs": tabs,
                     "state_changes": changes}],
    }
```

**Empty list.** When no tab opens, `changes` is `[]`. The `state_changes` field takes 1 to 200 entries and expresses "nothing to report" by being absent, so omit it in that case.

**Extra field.** A `tab_opened` change carries only `tab_id`. The `title` and `url` live on the matching `tabs` entry, which must have the same `tab_id`.

**Which tabs count.** Only tabs that this call opened and that remain open at its end qualify. If `opened` also collects tabs from an earlier failed call, drop them: such a tab gets no deferred `tab_opened` and simply shows up in the next result's `tabs` inventory.

**Toolset family.** The optional `toolset_name` on a toolset member's result names the family of the paired `tool_use`. It is 1 to 64 characters matching `^[a-zA-Z0-9_-]+$`.

```python
def build_result(tool_use, tabs, opened_this_call):
    open_ids = {t["tab_id"] for t in tabs}
    changes = [{"type": "tab_opened", "tab_id": t["tab_id"]}
               for t in opened_this_call if t["tab_id"] in open_ids]
    state = {"type": "browser_state", "tabs": tabs}
    if changes:
        state["state_changes"] = changes
    result = {"type": "tool_result", "tool_use_id": tool_use["id"],
              "content": [state]}
    if tool_use.get("toolset_name"):
        result["toolset_name"] = tool_use["toolset_name"]
    return result
```